Organizing folders, deduplicating files and writing spreadsheet formulas were jobs that people with no prior terminal experience handed to agents they created themselves. Anthropic recounted being surprised by the number of these non-technical users. The tool they were trying out was Claude Code, after its 2025 release, and Anthropic told the story in its article on how people use Claude Cowork.